**Sort order for projects and attachments?**

*Is it newest first? I'm diffing Claude Enterprise Compliance API exports and one project's attachments don't look chronological at all.*

Results run oldest first. The Compliance API orders projects by creation date, ascending. A project's attachments are ordered by `created_at`, also ascending, and when two attachments share a timestamp, `id` decides their order.

The project you noticed may belong to the new projects experience, in which Claude runs the work in remote sessions. For those projects, List project attachments sorts by file path and not by `created_at`. If your diff relies on chronological attachments, don't assume the response order provides that for every project. Account for the file-path ordering in your comparison.